**New to evals here. My script has to feed test inputs into our Claude app somehow. What are my options, and how do I choose?**

You have three:

1. Call the app's real entry point directly.
2. Hit the real production API or endpoint with test or mock user IDs.
3. Call a thin test-mode wrapper around the entry point that mocks only what touches production.

Choose whichever is closest to production while still being safe to run N times in a row, since an eval repeats the app across many cases. An app that only reads input and returns text may be safe to call directly. One that sends an email on each call needs test accounts or the wrapper. Rebuilding the Claude API call in your script isn't an option, because it skips the app's retry logic, tool wiring and context assembly.